Creating a legal request, updating a task or adding a comment are actions Claude can take for a user only when that user has allowed them at connection time. The permission covers both creating and updating three record types: requests, tasks and comments. This opt-in arrangement belongs to the Sandstone connector, which links Claude to Sandstone's system for legal departments.